A tutoring marketplace for musicians gives every partner school its own slice of Claude usage, created by a signup script. One morning the script gets a `400` error with the message `Workspace limit reached`.

The slices are Claude Platform workspaces, and an organization can have up to 1,000 of them by default. Archived workspaces don't count toward that number, so archiving the ones for schools that have left makes room. If all 1,000 are in use, the way to get more is to contact the organization's account team.

Retiring the default workspace is no way to gain a slot. Every organization has a default workspace that cannot be renamed, archived or deleted, and it is already left out of the count. An organization at the default limit has 1,000 active workspaces that it created, plus the default one.